**Avoiding a false "fallback answered" message in a shell script**

A script that reports success whenever a fallback model shows up in usage data can be wrong, since under Claude API refusal fallbacks (beta) that model can refuse too. Rule out a refusal, then confirm the served-by entry. The second step also catches sticky turns, where `content` has no `fallback` block. With the JSON response stored in `$response`, the entry to count has the type `fallback_message`:

```bash
[ "$(echo "$response" | jq -r '.stop_reason')" != "refusal" ] && \
  echo "$response" | jq -e '[.usage.iterations[]? | select(.type == "fallback_message")] | length > 0' > /dev/null && \
  echo "served by fallback"
```